**Q: My mod still has work in flight when a `claude -p` run finishes. How can I get Claude Code to hold off exiting until it's done?**

Register the work with `$.session.waitUntil`, which Claude Code 2.1.333 (November 30, 2026) added for mods. With it, `claude -p` runs and SDK runs wait at exit for work that a mod registers.

The wait has a cap of 30 seconds. It is not open-ended, so keep the registered work short enough to finish in that window, such as a final request or a last file write. The wait is for work that the mod registers, so make the `$.session.waitUntil` call for each job that needs it.